**One model inside Plan Mode, another outside it (Claude Code)**

Running a Sonnet model outside Plan Mode and an Opus model during Plan Mode is the behavior of `opusplan` in Claude Code. To choose the exact model ID for the side outside Plan Mode, set `ANTHROPIC_DEFAULT_SONNET_MODEL`. To choose it for the Plan Mode side, set `ANTHROPIC_DEFAULT_OPUS_MODEL`. Pinning either variable also changes the matching `sonnet` or `opus` alias. In a `settings.json` file, with placeholder IDs, the pair looks like this:

```json
{
  "env": {
    "ANTHROPIC_DEFAULT_SONNET_MODEL": "your-sonnet-model-id",
    "ANTHROPIC_DEFAULT_OPUS_MODEL": "your-opus-model-id"
  }
}
```